# Four assumptions to drop when reading Claude's reply in Python, C# and Go

Developers new to the Claude API's Messages API often guess at how a reply is shaped. In the snippets below, `message` is the reply that an Anthropic SDK call returned.

**"The content is a string."** It is a collection of content blocks. Python and TypeScript expose it as `message.content`, while C# and Go capitalize it as `message.Content`. The starter programs test each block for text first, which is why they output Claude's answer as text.

**"The Python call must be awaited."** With the `anthropic.Anthropic()` client, `client.messages.create` is called without `await`. This file, `quickstart.py`, runs with `python quickstart.py`:

```python
import anthropic

client = anthropic.Anthropic()

message = client.messages.create(
    model="claude-opus-5-6",
    max_tokens=1000,
    messages=[{"role": "user", "content": "Name three uses for stale bread."}],
)

for block in message.content:
    if block.type == "text":
        print(block.text)
```

**"Every starter compares the type to `"text"`."** Python's does. The Anthropic C# SDK offers `TryPickText`, which fills an `out` variable for a text block:

```csharp
foreach (var block in message.Content)
{
    if (block.TryPickText(out var textBlock))
    {
        Console.WriteLine(textBlock.Text);
    }
}
```

The Anthropic Go SDK's starter relies on a type assertion:

```go
for _, block := range message.Content {
	if textBlock, ok := block.AsAny().(anthropic.TextBlock); ok {
		fmt.Println(textBlock.Text)
	}
}
```

**"Blocks matter only in replies."** In Go they appear in the request as well. `anthropic.NewTextBlock("...")` creates the text block, and `anthropic.NewUserMessage(...)` wraps it into the user turn that goes in the `[]anthropic.MessageParam` slice.